On a museum's audio-guide kiosk, answers about medieval siege weapons scroll onto the screen as Claude Opus 5.6 writes them. The developer worries about a refusal arriving mid-answer and plans to hold back all text until the reply finishes.

Buffering isn't needed with server-side fallback, a beta on the Claude API and on Claude Models on Google Cloud (Anthropic managed). When a safety classifier refuses partway through a stream, another model can take over. The kiosk keeps showing text as it arrives and marks the handover point, where a `fallback` block appears.

Send the beta header `server-side-fallback-2026-07-01` and add the field:

```json
{ "model": "claude-opus-5-6", "fallbacks": "default" }
```

Each attempt's `max_tokens` limits only that attempt's output, so the streamed total can be higher. With structured outputs, unfinished JSON can come before the `fallback` block, so read the last `text` block.